`$.ui.toast` and `$.ui.open` both took new options in Claude Code 2.1.333. They are interface calls for mods, the plugin code that extends Claude Code through `$` calls. `$.ui.toast` now accepts `place`, `key` and `priority`, which allow a mod to keep, replace and remove one line on the notification bar. `$.ui.open` now accepts `wait`, which makes the call resolve when the pane closes, with the `value` that was passed to `$.ui.close`.